A Claude Enterprise member who takes their limit from a seat tier still appears as a user in the Spend Limits API listing at `GET /v1/organizations/spend_limits/effective`. Their `scope` reads `{"type": "user", "user_id": "user_01AbCdEfGh"}`, and the inheritance shows up in a different field, `source`, as `{"type": "seat_tier", "seat_tier": "enterprise_standard"}`. Identity details sit in `actor`, an object of type `user_actor` holding `user_id`, `name`, `email_address` and a `deleted` flag. Alongside these are `currency`, `period` and a `spend_limit_id` such as `spl_01XyZaBcDeFgHiJkLmNoPq`.